A veterinary-software vendor feeds its engineers' Claude sessions into a team dashboard. Occasionally a request fails with a 503 that mentions tags, and the developer's loop retries it instantly.

On the Compliance API's local session endpoints (sessions that run on users' machines), the message beginning "The tags of one or more sessions can't be read right now." means that the API cannot read a session's tags. Wait at least the number of seconds in the `retry-after` header, back off exponentially if the error repeats, and resend the same `page` cursor without advancing it. In Python:

```python
backoff = min(2 ** attempt, 60)
time.sleep(max(backoff, int(resp.headers["retry-after"])))
# resend the request with the same page value
```

If the error recurs across runs, contact your Anthropic representative and include the `request-id` response header.